Weights of 0.5 for price, 0.3 for lead time and 0.2 for reliability decide which supplier ranks first in the StockPilot workshop. Price and lead time enter as one minus their normalized values, which run from 0 (best) to 1, so the formula is `score = 0.5 × (1 − norm_price) + 0.3 × (1 − norm_lead_time) + 0.2 × reliability`. The top scorer is picked, though overrides for particular suppliers follow afterward and an expedite flag sets the score aside. The formula appears in Anthropic's `supplier-selection` skill.